**Q: We're an AWS shop choosing between Amazon Bedrock and Claude Platform on AWS for a browser automation agent. What do we gain or lose in models?**

Each has models that the other lacks for the browser and computer use toolsets in the Python and TypeScript SDKs:

| Platform | Listed here but not on the other |
| --- | --- |
| Claude Platform on AWS | Claude Fable 5.2, Claude Opus 5.6, Claude Sonnet 5.6 |
| Amazon Bedrock | Claude Mythos 5.1, Claude Mythos 5 |

Eight models appear on both: Claude Opus 5.5, 5 and 4.8, Claude Sonnet 5.5 and 5, Claude Haiku 5.5, and Claude Fable 5.1 and 5. One of those eight keeps either platform open to you. Both platforms offer the toolsets in beta through the Messages API.